The Notion connector for Claude Tag gives Claude the ability to read and search a Notion workspace. Once it is set up, Claude can ground its answers in that workspace's content in any channel where the connector is on. What Claude can actually read is limited to the pages and databases that have been shared with the Notion internal integration whose secret the connector holds.